Claude Code runs locally, on the developer's own machine. To get inference, meaning the model's responses, it sends context to Anthropic's API, and no third-party servers sit in between. For organizations on the Enterprise plan, the code and prompts that Claude Code sends aren't used to train models. That training statement is tied to the Enterprise plan. More detail is at code.claude.com/docs/en/data-usage.